Whether Claude should get a set of access in one Slack channel or a whole workspace, the beta Claude Tag API (Claude Enterprise organizations only) uses a single Python SDK method to attach that Bundle, `bundles.targets.create()`:

```python
client = anthropic.Anthropic()

target = client.beta.organization.claude_tag.bundles.targets.create(
    "capp_011CZkZjLP1cWxj5EtMmdgbq",
    target={
        "type": "slack_workspace",
        "slack_workspace_id": "slws_011CZkZnWa7xPc3uJfZe5LgT",
    },
)
```

The channel form is `target={"type": "slack_channel", "slack_channel_id": "slch_011CZkZmRt4vNq8sHbYw2KdX"}`. Keep sensitive Bundles on private channels only: workspace attachments extend to public channels, and members of a channel can use its Bundles through Claude.